**Questions about oversight in the AI-native SDLC playbook**

Anthropic's AI-native SDLC playbook (Louis Claxton, August 21, 2026) has Claude running non-interactively in the CI/CD pipeline in Stage 5: Deploy and headless in Stage 6: Maintenance. These answers cover how that work is controlled and measured.

*Can the agent release to production by itself in the CI/CD play?*
It cannot. The playbook states the governing principle as "the agent may act up to the production gate and cannot pass it."

*What enforces that principle?*
Three controls do. Branch protection makes every change the agent writes a PR, leaving no direct path to main. A production deploy hook, a script that runs before Claude acts, holds the release until a named release manager authorizes it. Permission tiers set per environment determine how much the agent may do before it reaches the gate.

*How can a reviewer tell the agent's actions from an engineer's?*
Each non-interactive run acts under the agent's own identity. The pipeline log therefore records what the agent did separately from what the engineer who triggered it did.

*When Stage 6 runs headless, who checks each step?*
An independent confidence gate sits between stages. It takes one of two forms, a deterministic check or an adversarial reviewing agent, and its decision is whether the previous stage's output continues or is escalated to a human.

*How does a team know the CI/CD play is working?*
The playbook pairs two indicators. The leading one comes from the CI/CD pipeline logs and is the share of pipeline failures triaged without paging a human. The lagging one is the set of DevOps Research and Assessment (DORA) measures, which the CI system and deployment tooling already emit.